**Two Directories Named `servers` in anthropics/healthcare: A Comparison**

The `anthropics/healthcare` GitHub repository, home of the Claude for Healthcare plugin, has two paths that end in `servers/`. Both concern connections for healthcare data, but they hold different things and reach users in different ways.

| | Top-level `servers/` | `plugins/healthcare/servers/` |
|---|---|---|
| Position | Root of the repository | Inside the healthcare plugin |
| Role | Source for customer-hosted MCP (Model Context Protocol) servers | Location of the bundled FHIR connector |
| Contents | Nothing yet, according to its README | The FHIR connector |
| Form of delivery | npm or PyPI artifacts, not installable plugins | Shipped as part of the healthcare plugin |

The top-level directory is reserved for servers that a customer deploys on their own as standalone software, in cases where the data never leaves that customer's network. Clearinghouse 835s and eligibility data are the two examples its README names. Whatever packages it comes to hold are npm or PyPI artifacts, so they are not installed as plugins.

The FHIR connector took the other route. Instead of living in the top-level directory, it ships bundled inside the healthcare plugin, which is installed with these two commands:

```bash
/plugin marketplace add anthropics/healthcare
/plugin install healthcare@healthcare
```

A reader who opens the top-level `servers/` directory in search of the FHIR connector finds a README that redirects to `plugins/healthcare/servers/`.